**How can my code tell what speed a Claude API request really ran at? I inherited a service that sends `speed: "fast"` to Claude Opus 4.6.**

Read `usage.speed` in the response, which reports the speed that was used. It matters for your service because Anthropic removed fast mode for Claude Opus 4.6 on June 29, 2026. After that date, a request to `claude-opus-4-6` with `speed: "fast"` did not return an error. It ran at standard speed and was billed at standard rates instead of premium pricing. A successful response therefore doesn't show that fast mode was applied, while `usage.speed` does. To continue using fast mode, Anthropic advised migrating to Claude Opus 4.8.